`response.content` is the value to store as the assistant turn when compaction is enabled on the Claude API. Compaction (beta; Fable / Mythos 5/5.1/5.2, Opus 4.6+, Sonnet 4.6+) summarizes earlier context server-side and returns a `compaction` block. That block has to be passed back on subsequent requests. Appending the whole content array preserves it, whereas appending only the text does not. In TypeScript:

```typescript
// response comes from client.beta.messages.create with compaction enabled
messages.push({ role: "assistant", content: response.content });
```